**Q: How does the computer-use-best-practices demo keep clicks landing in the right spot when it sends screenshots to Claude?**

It handles this through correct screenshot sizing. In the computer-use-best-practices quickstart from anthropics/claude-quickstarts, the file `computer_use/image.py` ports the API's reference resize, meaning it reimplements that resizing logic in the demo's own code. The README gives two results of this: the model sees exactly the pixels you send, and click coordinates stay accurate. If you are adapting this macOS reference implementation for your own agent and want to understand how it sizes screenshots, `computer_use/image.py` is the file to read.